A team sees Messages API requests failing with a 503 error coded `cmek_key_unreachable`, yet no one in the organization has heard from Anthropic. That silence is expected on Claude Platform. Anthropic usually emails when a key has been revoked or disabled, but it notifies no one when the key management service is unreachable. The key involved is the workspace's customer-managed key (CMEK), held by the customer in AWS KMS, Google Cloud KMS or Azure Key Vault.